Does gracefully stopping a self-hosted worker erase an agent's memories? It does not. In Claude Managed Agents (beta), the memories stay in the memory store, and what the worker removes is its local copy of each attached store. The same removal happens whenever the worker finishes with a session. Those local copies are set up when the worker claims the session, one directory per store, at `/mnt/memory/<store>/`.